After a client project ended, Daniel's consultancy archived the workspace it had used. Months later he finds that workspace's ID still listed in the settings of the firm's trace exporter. He wonders whether the entry is stuck there now that the workspace is archived.

It is not stuck. The Claude API's beta Remove a Telemetry Destination Workspace endpoint, which takes one workspace off the workspace list of a telemetry destination (the receiver of workspace spans), works on archived workspaces too. Daniel sends the usual request with the archived workspace's `wrkspc_...` ID:

```bash
curl https://api.anthropic.com/v1/organizations/telemetry_destinations/$DESTINATION_ID/workspaces/$WORKSPACE_ID \
    -X DELETE \
    -H 'anthropic-version: 2026-10-21' \
    -H "Authorization: Bearer $ANTHROPIC_API_KEY"
```

The archived workspace still has to be on the list; if it isn't, the API answers 404.